**Where severance, final pay and offer letter settings live**

A severance framework, release language, per-state final pay timing rules and high-risk flags are stored together in the practice profile of Anthropic's Employment Counsel plugin, under the heading termination review. Settings for the start of employment, namely the offer letter template, restrictive covenants posture, background check vendor and standard at-will language, sit under hiring review. Both headings appear in the map of editable settings that the employment-legal `customize` skill in anthropics/claude-for-legal asks Claude to show.